**Non-streaming fallback: usage shows output I never received**

*Odd one. With the server-side fallback beta on the Claude API, not streaming, the first model's usage entry shows output tokens, but none of its text is in `content`. Bug? And surely I'm not paying for it?*

That is the expected result of a refusal partway through. In a non-streaming response, `content` opens with the `fallback` blocks, which mark each switch of model, and the fallback model's content comes after them. Whatever the first model wrote before refusing is left out, and the fallback model begins without it.

You do pay for it. The dropped output appears in `usage.iterations` under the first model and is billed, so a cost estimate built from the visible content alone will run low on these turns.